`elicit_form_inputs` is a parameter of the `display_pdf` tool in the view-pdf skill, part of Anthropic's pdf-viewer plugin. For simple, well-labeled forms, the skill says to set it when opening the PDF:

```
elicit_form_inputs: true
```

The user is then prompted for values upfront. This takes the place of the step-by-step visual workflow, in which Claude inspects the fields, asks for values, runs `fill_form` and shows a screenshot.